A video-captioning company is moving a Claude-powered subtitle checker from Azure Container Apps to Azure Kubernetes Service (AKS). The checker signs in to the Claude API with its Azure identity, and the developers want to know what changes with the move.

The checker relies on Workload Identity Federation (WIF), in which a Microsoft Entra ID token is exchanged for an Anthropic access token. Azure has two paths for it:

- **Managed identity:** VMs, VM Scale Sets, App Service, Functions, and Container Apps.
- **Entra Workload Identity:** AKS.

The move therefore switches the checker from the first path to the second. What differs between them is only how the workload obtains its token. On either path, the token presented to Anthropic carries the tenant-specific Entra issuer, and its `sub` and `oid` claims hold the managed identity's object ID.